Copyright and licensing restrictions keep a small amount of Oak's teaching content out of reach for anyone accessing it through Claude. Users who want to explore the complete collection are pointed to thenational.academy, where the full library is found. This limit is stated in the Claude marketplace listing for the Oak National Academy connector.